Switching Git branches can alter many skill, command, or agent files at the same moment, and Claude Code may cover all of them with one hook run. The path that the hook receives can then point to just one of those files, or to their containing folder, rather than listing each change. This is how the `file_path` field of the `ConfigChange` hook event behaves for grouped changes, so a script can't rely on it to identify every modified file.